**Our company standardized on Foundry. Did we give up OpenTelemetry?**

*Long story, but procurement moved us onto Microsoft Foundry for Claude, and I'd been counting on OpenTelemetry to chase down slow requests. I figured tracing was something only Anthropic-run platforms had. How much do I lose?*

Your use case survives. Microsoft Foundry has OpenTelemetry tracing available for the Messages API, and every Claude model is included, so you can still use spans (the individual steps of a trace) to debug slow or failed requests. The boundary is that Foundry lists just that one API with OpenTelemetry support. Managed Agents isn't listed for it; tracing of Managed Agents appears for the Claude API, Claude Platform on AWS, and Claude Models on Google Cloud (Anthropic managed).